The graphing skill, which Anthropic publishes in the claude-tag-data-viz plugin of the anthropics/claude-tag-plugins repository, sets Inter as the default chart font. Only two situations change it: the user names a typeface, or the destination of the chart has a documented brand font. In the skill's chartkit helper module, both `theme(bg, font)` and `write_html(out, data, component_js, title, bg, font)` take a `font` argument.